**Q: Two config questions on the Claude Code iMessage plugin: can I lock access to the config file only, and can I move where its state is stored?**

Both are handled by environment variables. Setting `IMESSAGE_ACCESS_MODE` to `static` disables runtime pairing, so the iMessage plugin reads `access.json`, its access-control file, and nothing else for access. That variable has no default value. For the location, `IMESSAGE_STATE_DIR` overrides the directory where `access.json` and pairing state live; its default is `~/.claude/channels/imessage`. Neither variable is required to install the plugin. The `access.json` schema is documented in the plugin's ACCESS.md file.